The AWS MCP Server is a managed server that gives agents access to AWS through MCP. In the Claude marketplace it appears under the shorter name "AWS MCP", with the tagline "Give agents secure access to AWS via MCP" and an "Add to Claude" link. The two names refer to the same offering: one is the title of the marketplace listing, and the other is the name used in its description.